For a year, a grant-writing assistant has used Anthropic's Python SDK only to exchange messages with Claude. Two new jobs have appeared. The team wants a long-running agent that Anthropic hosts, and it wants to script some administration work. A developer assumes that both need a separate library.

The SDK already installed reaches further than messages. Anthropic's client SDKs cover Claude Managed Agents, the product that runs agents in Anthropic's managed infrastructure, so the hosted agent can be driven from the same `anthropic` package. They also cover most of the Admin API.

"Most" is the limit to respect. The client SDKs do not cover the whole Admin API, so the developer should confirm that each administrative operation the script needs is available in the SDK before relying on it. This coverage applies to the client SDKs generally, not only to Python.